Hannah, a newsletter editor, copies paragraphs from her Google Doc into Claude, then pastes the rewrites back, losing track of her reviewers' remarks along the way. She has Google Drive connected and wonders what is missing. Live editing comes from the Google Docs, Google Sheets, and Google Slides connectors, which are separate from the Google Drive connector. With them, Claude edits a file live in a pane beside the chat while Hannah works in that same file at the same time. They also let Claude create new Docs, Sheets, and Slides files, and read and work with comments and suggestions in Google Docs. The pane works on Claude on the web in Chrome and on Claude Desktop with the built-in browser on. Searching, uploading, and sharing files remain the Drive connector's job.